**Q: Odd one: during a long quiet stretch, my loop over a Claude Managed Agents stream just finished. No exception, no final event. Does that mean the agent is done?**

Don't read it that way. The Claude Managed Agents server can end a quiet event stream with no error, so a clean end of iteration isn't a completion signal. Only two events are: `session.status_terminated`, or `session.status_idle` with a `stop_reason.type` other than `requires_action`.

Track whether your loop left through one of those two breaks. If the stream threw or simply ended first, run the lossless reconnect again. In the TypeScript SDK that means opening `client.beta.sessions.events.stream(session.id)`, reading the full history with `client.beta.sessions.events.list(session.id)`, and then consuming the live stream while deduping on event ID. The history step matters because the stream uses SSE, which has no replay.